Where do an agent's vault credentials live when you operate the Claude Managed Agents server yourself? The self-hosted server can place them in your secret manager, and it supports four: HashiCorp Vault, Azure Key Vault, Google Cloud Secret Manager, and AWS Secrets Manager. This storage choice is separate from two neighboring features. Agent identity gives each agent a signed token, and environment variable credentials keep real secret values out of sandboxes.